**The order of `phases` is not guaranteed**

`phases`, in the `workflow_run.created` event of Claude Managed Agents (beta), lists the named stages that a workflow declares. A workflow is a program an agent writes to run many agents. Phases run one at a time, in the listed order, each at most once, but the API does not guarantee this. Client code should handle three cases: more than one open phase, a phase that isn't in `phases`, and a listed phase that never starts, even in a run that completes.